A bill for more units than were delivered is always either theft or a mistake, whereas a slight change in price often just reflects the market. That reasoning leads to two different default rules for vendor bills: zero tolerance for quantity overages, and a margin for price, which is flagged only above 2% or USD 25 per line, whichever is larger. The argument and the deliberately uneven defaults, used when an owner has no policy, come from the ap-processor skill in Anthropic's small-business plugin.